**HubSpot and Salesforce Compared in Windsor.ai for CRM**

Windsor.ai for CRM, a plugin in the Claude marketplace, can change records in a customer relationship management (CRM) system as well as report on them. Its listing names different write actions for HubSpot and for Salesforce. An upsert, which appears for both, updates a record that exists and creates one that does not.

| | HubSpot | Salesforce |
|---|---|---|
| Create | Contacts, companies, tasks, notes and deals | Records |
| Update | Contacts and deals | Records, including in bulk |
| Upsert | Contacts | Records in bulk |
| Other Salesforce actions | | Delete records and convert leads |
| Platform skill | hubspot | salesforce |

The two platform skills are also described differently. The hubspot skill analyzes HubSpot CRM and marketing data, whereas the salesforce skill both analyzes and updates Salesforce through Windsor.ai. Two more CRMs have skills of their own. The pipedrive skill analyzes and updates Pipedrive, and the gohighlevel skill analyzes GoHighLevel CRM data such as contacts, opportunities, pipeline stages, deal value, appointments, campaigns and lead sources.

A separate skill, crm-manage, makes confirmed changes through Windsor.ai in four CRMs: HubSpot, Salesforce, Pipedrive and GoHighLevel. Its description includes creating and updating HubSpot contacts, companies, deals, tasks and notes, and associating records.